### Fields of `SDKControlGetContextUsageResponse` that need Agent SDK v0.3.304

`categories[].id`, `mcpInstructions`, `pluginId` and `path` are optional fields in `SDKControlGetContextUsageResponse`, the type that `getContextUsage()` returns in the TypeScript Agent SDK. All of them require Agent SDK v0.3.304 or later. `mcpInstructions` is an array of `{ serverName, tokens }` entries. `pluginId` and `path` belong to the entries of `agents` and of `skills.skillFrontmatter`.

```typescript
// q is the Query object that query() returned
const usage = await q.getContextUsage();
for (const entry of usage.mcpInstructions ?? []) {
  console.log(entry.serverName, entry.tokens);
}
```